**Subscribing to a user's raw video in a Zoom Video SDK Windows app**

Receiving one user's raw video takes two calls. The app first needs a delegate object, here `videoCapture`, whose class implements `IZoomVideoSDKRawDataPipeDelegate`. It obtains the user's pipe with `IZoomVideoSDKRawDataPipe* pipe = user->GetVideoPipe();` and then runs `pipe->subscribe(ZoomVideoSDKResolution_720P, videoCapture)`, where the first argument names the resolution and the second the delegate. These lines come from the key patterns for Zoom's VSDK_getRawVideo sample in the samples guide of the Zoom plugin for Claude.